Business rules in an old system are often buried in its code, and extracting them is the opening move when a firm modernizes with Claude: Claude maps the legacy system and pulls those rules out. The reason for starting there is that agents perform best when they can read the system they are working on. Anthropic gives this reasoning in its guide "The AI investment firm."